`betaZodTool` is a beta helper in the Anthropic TypeScript SDK that defines a tool whose input is described by a Zod schema. It takes `name`, `inputSchema`, `description` and a `run` function. The tool is executed through `toolRunner`, and the result is in `finalMessage.content`.

```typescript
import { betaZodTool } from "@anthropic-ai/sdk/helpers/beta/zod";
import { z } from "zod";

const anthropic = new Anthropic();

const weatherTool = betaZodTool({
  name: "get_weather",
  inputSchema: z.object({ location: z.string() }),
  description: "Get the current weather in a given location",
  run: (input) => {
    return `The weather in ${input.location} is foggy and 60°F`;
  }
});

const finalMessage = await anthropic.beta.messages.toolRunner({
  model: "claude-opus-5-6",
  max_tokens: 1000,
  messages: [{ role: "user", content: "What is the weather in San Francisco?" }],
  tools: [weatherTool]
});

console.log(finalMessage.content);
```